From head office, a construction manager wants to steer the motorized camera at a building site during a meeting. Her developer must handle three cases: no usable camera, control already held, and permission still needed.

The Zoom plugin's Meeting SDK example for remote PTZ (Pan-Tilt-Zoom) control handles them in order. It gets a helper with `GetMeetingCameraHelper(targetUserId)`, where null means the user was not found or has no controllable camera. If `CanControlCamera()` is true, it proceeds immediately. Otherwise it calls `RequestControlRemoteCamera()` and waits for the result callback, `onCameraControlRequestResult`.

```cpp
m_currentCameraHelper = m_videoCtrl->GetMeetingCameraHelper(targetUserId);
if (!m_currentCameraHelper) {
    return;
}
if (m_currentCameraHelper->CanControlCamera()) {
    OnCameraControlGranted();
} else {
    m_currentCameraHelper->RequestControlRemoteCamera();
}
```

`m_videoCtrl` is the `IMeetingVideoController`, and `OnCameraControlGranted()` is the example's own method that moves the camera. The wait exists because control applies to participants who have granted permission.